Claude's file tools may keep refusing paths outside the working directories after you edit one Claude Code settings file. Either another user, project, local or managed file still turns the block on, or the session hasn't been restarted. To end the restriction, delete `permissions.blockReadsOutsideWorkingDirectories` (a key that requires Claude Code v2.1.257 or later) from each file where it is set, and restart all sessions that are running.